Three mappings in the Claude Tag Custom Gateway sample treat a token's subject identifier differently. Subject pins compare the whole identifier exactly. The optional `organization_principals` mapping departs from exact matching as a deliberate policy exception, matching a single organization's complete prefix anchored at `/agent/`. The optional channel mapping ignores the identifier. Exact matching is what draft-ietf-wimse-identifier specifies; that draft from the IETF WIMSE working group defines the Workload Identifier URI form. The gateway checks its scheme, stored as one named constant in `gateway/constants.py`: `wimse://`.